**How Claude knew the calendar's headcount limit**

A user asks an example Claude API agent running `claude-opus-5-6` to book a one-hour all-hands with 15 email addresses. The expected reply is: "I tried to schedule the all-hands but the calendar only allows 10 attendees per event. I can split this into two sessions, or you can let me know which 10 people to prioritize." The number 10 reached Claude through the failed `create_calendar_event` call. Its `tool_result` block was marked `is_error` and carried a descriptive message, "Too many attendees (max 10)".